**`inferenceCredentialHelperWindows` in Claude Desktop**

`inferenceCredentialHelperWindows` holds the absolute path of the credential helper executable on Windows devices. Claude Desktop v2.2553.0 (2026-09-17) added it for third-party (3P) deployments. On Windows, the app uses this key instead of `inferenceCredentialHelper`. As a result, one configuration can serve Windows devices as well as macOS or Linux devices.